Family-history searches on a genealogy site are handled by an agent built on `claude-opus-5-6`. It queries census and parish record tools, sometimes for far longer than a simple question deserves. The developer tried writing "don't spend too long" in the prompt, but that wording gives the model no quantity to plan around.

Task budgets on the Claude API supply the quantity. The developer states how many tokens Claude has for the full agentic loop, and that figure covers thinking, tool calls, tool results and output together. `claude-opus-5-6` then receives a running countdown, uses it to decide which work comes first, and finishes gracefully as the tokens are consumed. The budget is advisory: it informs the model's own pacing. The feature is in beta, so the request needs the `task-budgets-2026-03-13` header along with this setting inside `output_config`:

```json
"task_budget": {"type": "tokens", "total": 64000}
```